Dmitri's support bot prints Claude's first reply to the customer, and that reply turns out to be a request to look something up, with no answer in it. He needs to tell a request from a finished reply. The Messages API's `stop_reason` field, which says why Claude stopped, separates the two. The April 3, 2024 Claude Cookbook recipe for the Wolfram Alpha LLM API (Python SDK, `claude-haiku-5-5`) demonstrates it.

In its population example, the first response stopped with `tool_use`. The application ran the `wolfram_alpha` tool and returned the output in a second request, after the original prompt and Claude's first message:

```python
{
    "role": "user",
    "content": [
        {
            "type": "tool_result",
            "tool_use_id": tool_use.id,
            "content": str(tool_result),
        }
    ],
}
```

The second response stopped with `end_turn` and held one text block, the answer that Dmitri's bot should show.